**Q: I thought a Zoom Cobrowse session was strictly one agent and one customer. True?**

No. The customer support co-browsing guide in the partner-built Zoom plugin, found in the `anthropics/knowledge-work-plugins` repository, puts the maximum at 5 agents per customer session. That cap is one of four session limits the guide lists among its security considerations. Tokens expire after 2 hours, which matches the expiry in the guide's JWT example, `const exp = iat + 60 * 60 * 2;`, where `iat` is the issue time in seconds. A session ends automatically after 10 minutes of inactivity. HTTPS is required for all connections.